# Reading a Claude Code self-hosted runner's basic metrics

A self-hosted environment runs Claude Code cloud sessions on your own hosts. The feature is in public beta on Team and Enterprise plans. The process that executes the sessions is the runner, and each runner publishes Prometheus metrics at `GET /metrics` on the port that also serves `/healthz`. Its series names begin with `claude_code_self_hosted_runner_`. The optional autoscaling orchestrator, which starts runners as sessions queue, is a separate process and exposes separate series at `GET /metrics` on the port of its own `/healthz`.

Three series describe the runner itself. `claude_code_self_hosted_runner_info{runner_id,version,client_label}` always has the value `1`, so its information is in the labels, which serve fleet inventory and version-drift detection. `claude_code_self_hosted_runner_capacity` shows the configured `--capacity`. `claude_code_self_hosted_runner_active_sessions` shows how many sessions are running now.

Four counters follow sessions through their lives, each labeled by `client_platform`, the session's origin. `claude_code_self_hosted_runner_sessions_started_total` counts the session child processes spawned over the runner's lifetime. It has one series per origin, such as `web_claude_ai`, `ios`, `android`, `desktop_app`, or `claude_code_cli`, and uses `unknown` when the server didn't send an origin. Add the series together for a fleet total:

```promql
sum(claude_code_self_hosted_runner_sessions_started_total)
```

The other three counters record how sessions ended:

- `claude_code_self_hosted_runner_sessions_completed_total` counts sessions that ended cleanly, a category broader than a plain clean exit.
- `claude_code_self_hosted_runner_sessions_failed_total` counts sessions that ended in failure.
- `claude_code_self_hosted_runner_sessions_interrupted_total` counts sessions that the runner terminated for an operational reason rather than a session outcome.